A probabilist watching her proof run notices that at the fourth round the character of the work changes and a different kind of sub-agent starts appearing. She wants to know why, and whether she can move that turning point.

She is seeing ESC_ROUND, the escalation round of `/math-proof:siege` in the math-proof plugin for Claude Code. Its default is 4. From round ESC_ROUND on, provided the loop is still running, three things change. The wave cap, meaning the maximum number of queries per round, rises from WAVE to WAVE_DEEP. Every worker is a `math-proof-worker-deep`, the higher-effort worker. The plan brief carries its escalation clauses. To delay the switch on a new run, she sets the value before the problem:

```
/math-proof:siege ESC_ROUND=6 <problem statement>
```